**Q: I figured that revoking Anthropic's roles on our Enterprise Frontier Safeguards bucket would leave it empty. Why is it still full of objects?**

Removing access isn't a cleanup step. In Enterprise Frontier Safeguards (EFS, in beta), taking away Anthropic's IAM roles leaves the contents of a customer-owned Amazon S3 bucket in place, and the data types leave in different ways.

Sealed Safety Data stays until you delete it yourself. Transcripts and Safety Cases that were already written stay until the bucket's lifecycle rules expire them.

Before you discard the bucket, note that you're meant to keep it, and Anthropic's access to it, until everything inside is past the retention period and the bucket no longer appears under **Storage destinations** in the Claude Console.